Priya runs a small help app that answers questions about networking. Her testers complain that after they type a question they stare at a spinner for several seconds, and then the whole answer lands at once.

The cause is the call she uses. In the Anthropic Python SDK, `client.messages.create()` returns only once Claude has written the entire reply, so the app has nothing to display until then. How long that takes varies from request to request.

Streaming from the Messages API on Claude Platform fits her problem. A streamed reply reaches the app a few words at a time, and the app can put those words on screen as they come. Her users begin reading while Claude is still writing the rest. In Python she switches to `client.messages.stream()` with the same arguments and loops over `stream.text_stream` to show each piece.